**Auditing our Claude reporting integrations. Which usage and cost endpoints are legacy now, and do they still work?**

These were marked legacy on October 29, 2026, when the Usage and Cost Analytics API launched in beta:

- The Usage and Cost API.
- Four endpoints of the Claude Enterprise Analytics API: `usage_report`, `cost_report`, `user_usage_report` and `user_cost_report`.

All of them remained supported, so the label did not break existing integrations. Two guides cover the move: "Migrate from the Usage and Cost API" and "Migrate from the Claude Enterprise usage and cost reports." The newer API reports through `/v1/organizations/analytics/usage` and `/v1/organizations/analytics/cost`. It launched as a beta that uses the `analytics-usage-cost-2026-08-24` header, which is worth weighing when you schedule the migration.